**`SessionStore` in the Claude Agent SDK for Python**

`SessionStore` is a protocol for session storage backends that arrived in version 0.1.64 of the Claude Agent SDK for Python, at full parity with the TypeScript SDK. The protocol was introduced with 5 methods: `append`, `load`, `list_sessions`, `delete` and `list_subkeys`. Version 0.1.64 also delivered `InMemorySessionStore` as a reference implementation of the protocol, transcript mirroring via `--session-mirror`, and the ability to resume a session from a store.